**Application Default Credentials as the last source of a project ID**

Application Default Credentials, Google's mechanism for supplying credentials to code, is the final place where a beta SDK client for Claude Models on Google Cloud (Anthropic managed) looks for the Google Cloud project ID. Three sources rank ahead of it: a value passed to the constructor, then `ANTHROPIC_GOOGLE_CLOUD_PROJECT`, then `GOOGLE_CLOUD_PROJECT`. The client uses the project that the credentials report only if none of those supplies one, and the fallback depends on the credential type carrying a project.